# Design note: one agent with browser, desktop, and custom tools

**Goal.** An agent built on the Claude API Messages API fills in web forms and also operates a desktop application. The browser use tool covers work inside webpages, and the computer use tool covers the whole desktop through screenshots and coordinates.

**Declaration.** All tools go in a single `tools` array. The `browser_toolset_20260801` entry can sit beside our own tools and other Anthropic-provided tools, including whichever version of the computer use tool the chosen model accepts. Two limits shape the array. A request may hold just one browser toolset entry, and the name `browser` is unavailable to every other entry.

**Name overlap.** Our custom `screenshot` tool needs no renaming, even though the browser toolset has a member called `screenshot`. The same holds for a computer toolset member that shares a browser member's name. The `toolset_name` field on a call tells them apart, and browser calls carry `"toolset_name": "browser"`. Our dispatcher reads it before looking at `name`.

**Coordinates.** The two toolsets work independently, so each gets its own handler. A browser `left_click` coordinate is measured in viewport pixels, whereas a computer coordinate is measured in desktop screenshot pixels.

**Browser settings.** All browser configuration belongs on the one entry, which accepts `configs`, `cache_control`, and `allowed_callers` in addition to `type`. The `configs` object is keyed by member name, and each value may set `enabled` and `defer_loading`. We start with no changes:

```json
{ "type": "browser_toolset_20260801" }
```

Under the defaults, 27 members are offered and `file_upload`, `javascript_exec`, `read_console`, and `read_network` stay off.